**Q: I found an `agents` folder in Anthropic's claude-quickstarts repo. That's their official agent SDK, right?**

No. The README for the `agents` project in the GitHub repository anthropics/claude-quickstarts says so in a note near the top: "This is NOT an SDK, but a reference implementation of key concepts." It describes the project as a minimal educational implementation of LLM agents using the Claude API. The folder is one part of Claude Quickstarts, a collection of projects designed to help developers get started building applications on the Claude API. Its purpose is to show how an agent is put together, using code that works against the Claude API.